**`Instruction file not loaded`**

In the conversation view of an interactive Claude Code session, this notice means that a memory file exists but wasn't loaded because a read restriction is in force. The parentheses give the reason, and the `path:` line names the file:

```text
Instruction file not loaded (a Read deny rule covers it):
path: .claude/rules/shared.md
```

When the restriction is one you intended, there is nothing to do, and the session runs without that file's instructions. Before v2.1.292, the file was named at the end of the same line, after the reason.